Continuing a Claude Code cloud session locally is done by running `claude --teleport <session id>`, with the id of the cloud session filled in. As of version 2.1.223, cloud sessions point users to this command themselves: that release added a `/teleport` hint that shows how to continue the work locally.